**Order of attempts when auditing a single Slack channel**

Starting from Slack's own identifier for a channel, work through these attempts with the Claude Tag API, a beta open only to Claude Enterprise organizations:

1. Run a lookup by Slack ID.
2. In an Enterprise Grid, repeat it with the Grid's ID.
3. If nothing turns up, read the channel's workspace with inherited values instead.

A successful lookup yields what the channel read requires, an ID that begins with `slch_`.